Idle servers in a cloud cost tool get shut down only when an engineer agrees, and the developer's test for agreement is one line: `messages[-1]["role"] == "user"`. One night a server went dark right after a slow usage report finished.

The tool uses async tools on the Claude Messages API: a slow call is answered at once with a `tool_result` whose `status` is `"running"`, and the outcome follows in a second `tool_result`. When Claude has ended its turn, the application can deliver that late result in a new `user` message that contains nothing else. The role says `user`, but no engineer wrote it, so it can't count as approval of a risky call in Claude's next response. The role test has to go. The shutdown function should refuse until the application's own records, filled by the approver, show a yes for that server.